A finance partner at an investment firm is skeptical that AI projects reach the income statement and wants an example with a number attached. Canto, a JMI Equity-backed digital asset management company, reported one. In Anthropic's "Voice of the CEO" interview, CEO Wain Kellum said the evidence "shows up in the work first, then in the numbers." The work he cited was agents on Claude handling half of Canto's support tickets and working on code reviews, UX, and QA. The number was 5 points of cash EBITDA (earnings before interest, taxes, depreciation, and amortization), added in 2026. Kellum said Canto was "midstream" in its move to an agentic operating model when it reached that figure. He expected to add meaningfully more the following year while continuing to grow the top line, which was a forecast rather than a result.